# Briefing for Developers Forking the Road Trip Planner

**What it is.** The road trip planner (`managed-agents/roadtrip-planner` in `anthropics/claude-quickstarts`) is a chat app whose backend is a Claude Managed Agents session, which is already resumable. It needs `@anthropic-ai/sdk` at version 1.0.0 or above.

**Server routes.** There are four:

- `/api/session` creates or resumes the session tied to the cookie and returns the event log.
- `/api/stream` proxies the session's server-sent events tail.
- `/api/chat` sends a single `user.message`.
- `/api/interrupt` sends `user.interrupt`.

The last route backs the Stop button. Stopping is a real API action: after the interrupt is POSTed, the agent winds down, and the UI goes back to ready when `session.status_idle` arrives.

**Client code.** Two files, `src/lib/use-managed-agent-session.ts` and `src/lib/transcript.ts`, hold all three client pieces: one EventSource on `/api/stream`, the SDK's `accumulateManagedAgentsEvent` running in the browser, and one fold from events to renderable turns. That fold serves both hydrated history and the live array, which is why a reload reproduces the streamed view, turn stats and all.

**Network rules.** Adding a vendor API touches two allowlists, and they must agree. The environment's `networking.allowed_hosts` governs which hosts the sandbox can reach; leave a host out and it never connects. The vault credential's `networking.allowed_hosts` governs where the secret may replace its placeholder; leave a host out and it gets the placeholder rather than the real key. The quickstart names exact hosts in both lists, since a wildcard on the credential would allow the real key to be substituted on an unintended host.